Ana has Claude make translation commits and then opens the pull requests herself. She wanted a lighter rule for them in Claude Approvals, so she wrote the condition `"ALL pr/authors = bot:claude"` in `.claude/approvals.yml`. It never came true.

The fact `pr/authors` holds the accounts that wrote or pushed a commit, plus the account that opened the pull request. With `ALL`, the list on the right has to include every other account in `pr/authors` besides `bot:claude`, and Ana is one of them:

```yaml
# on a rule
    override:
      - { if: "ALL pr/authors = [bot:claude, 'ana-acme']", verdict: { seats: 1 } }
```

Her login takes single quotes, and the `bot:` name takes none. The fix has a side effect: the condition now also matches pull requests that Ana wrote without Claude. In addition, on github.com, anyone with write access can have a cloud session commit code that can match `bot:claude`.